`reader.metadata` and `page.rotate(90)` are two pypdf features shown in the research-agent `pdf` skill of anthropics/claude-agent-sdk-demos. The first exposes document metadata through the attributes `title`, `author`, `subject` and `creator`. The second turns a page 90 degrees clockwise, and the skill calls it before the page is added to a `PdfWriter`.

```python
reader = PdfReader("document.pdf")
meta = reader.metadata
print(f"Title: {meta.title}")
print(f"Author: {meta.author}")
print(f"Subject: {meta.subject}")
print(f"Creator: {meta.creator}")
```

```python
page = reader.pages[0]
page.rotate(90)  # Rotate 90 degrees clockwise
writer.add_page(page)
```